**`drop_block` as a diagnostic for agent harnesses**

`prefix_mismatch_behavior: "drop_block"` makes the Claude API drop thinking blocks whose preceding history changed, which makes it useful for auditing a Claude Fable 5.1 harness. Run a session with it, send the required beta header `thinking-binding-controls-2026-08-01`, and log `input_transformations` to find edits to earlier turns. A second method is to capture the exact requests over a few normal turns and confirm that consecutive ones match up to the appended turns. The fragment omits other fields:

```json
{"thinking": {"block_binding": {"prefix_mismatch_behavior": "drop_block"}}}
```